**The Washington example in the employment-legal `customize` skill**

The `customize` skill in Anthropic's employment-legal plugin (anthropics/claude-for-legal) uses adding Washington to the jurisdictional footprint, the profile's list of places where employees work, to show how Claude should explain downstream effects. In the example, `/wage-hour-qa` and `/termination-review` start applying WA rules, `/handbook-updates` prompts for a WA supplement, and `/hiring-review` flags non-compete attempts in WA, which the example describes as unenforceable.